**Helping a screen magnifier follow the cursor in Claude Code**

Someone who works with macOS Zoom or a similar magnifier needs the tool to know where the cursor sits. Claude Code can support that by turning off its inverted-text cursor indicator and leaving the terminal's own cursor on display. To get this, assign `1` to the environment variable `CLAUDE_CODE_ACCESSIBILITY`. Adding it under `env` in `~/.claude/settings.json` applies it every time `claude` runs:

```json
{
  "env": {
    "CLAUDE_CODE_ACCESSIBILITY": "1"
  }
}
```